Session transcripts in Claude Managed Agents (beta) have no automatic removal. A session is a long-running interaction with an agent, and it is a stateful resource, so its transcript persists until the developer deletes it. A webhook event such as `session.status_idled`, which reports that the agent is awaiting input, describes a change in the session's status. Removing the transcript still takes a deletion by the developer.